The `is-this-a-problem` skill, part of the product-legal plugin in Anthropic's anthropics/claude-for-legal repository, loads its reference data from this file:

```
~/.claude/plugins/config/claude-for-legal/product-legal/CLAUDE.md
```

Within that file it reads the `## Risk calibration` section, a table that records what the user's company actually blocks and what it waves through. In the skill's own words, "The whole point of this skill is pattern-matching against that table."